**`user-invocable: false` in Claude Code skills**

`user-invocable: false` is a frontmatter line that keeps a Claude Code skill out of the slash command menu. Frontmatter is the block of settings at the top of a skill's file:

```yaml
---
user-invocable: false
---
```

The opt-out accompanied a change in Claude Code 2.1.0 (January 7, 2026), which made skills from `/skills/` directories visible in the slash command menu by default. Under that default, a skill without this line appeared in the menu.